**I figured a parent key could do everything a child key can, so I planned to call Get Project Usage with it to label my dashboard. Any catch?**

Yes, that assumption doesn't hold. In the Claude usage and cost analytics API (reports by project are in beta, header `analytics-usage-cost-2026-08-24`), a parent organization's key reports usage and cost across its child organizations, but it can't call Get Project Usage or Get Chat Project Usage.

To put names on your dashboard, retrieve them with each child organization's own Analytics API key. You can still pull the per-project numbers with the parent's key by grouping on `claude_project_id`, provided every organization that the request reads has access to project tags, and then match the names that you collected to the IDs in those rows.